On Friday evening a mobile developer, Sofia, closed her terminal in the middle of a long exchange with Claude Code about a checkout screen. On Monday she is about to retype the background from memory. Two shell commands bring earlier conversations back instead. From the same project folder she can run:

```bash
claude -c
```

This continues the most recent conversation in the current directory, so the folder she runs it from matters. To return to a previous conversation more generally, she uses:

```bash
claude -r
```

The `-r` form resumes a previous conversation. Both are typed in the terminal to start Claude Code, unlike session commands such as `/help`, which are entered once Claude Code is running.